Anyone following the RAG (retrieval-augmented generation) implementation lesson of "Building with the Claude API" needs a document to search. Claude Academy does not offer the course's notebooks, but it does provide that document, a fictional report, as a download. After being unzipped, the file belongs in the folder that holds the learner's code. The download is called report.zip, and the file inside it is report.md.